# Handoff memo: cloud resources are ready for the EFS workspace

**From:** Cloud admin
**To:** Organization Admin
**About:** Enterprise Frontier Safeguards (EFS, beta) on Claude Models on Google Cloud (Anthropic managed)

My part is finished, and these are the choices behind it.

**Bucket.** EFS requires a bucket of our own, so I created a new Google Cloud Storage bucket for this organization alone. An organization that already has a bucket can use that one, but ours had none. Please be sure about this bucket before any workspace uses it. From then on it's tied to this organization, we should treat the tie as permanent, and its storage destination can't be deleted. A later move to another bucket begins with a request to our Anthropic account team.

**Keys.** There are two, and they must stay distinct. One is the bucket's own key, created along with the bucket. The other is a customer-managed key that I made in Google Cloud KMS for the workspace. The second is optional: if you skip it, the workspace uses an Anthropic-managed key.

**Your steps**

1. Open the Data retention page at platform.claude.com/data-controls/retention and select **Organization** at the top. The bucket and key are added there.
2. Register the KMS key with Anthropic under **Encryption keys**, without attaching it to a workspace yet.
3. When you configure the EFS workspace, pick that key under **Encryption key**. You can't undo the attachment, so read the limitations of customer-managed keys first.

If the **Enterprise Frontier Safeguards** card can't be selected for the workspace, look at whether the bucket passed **Test setup**. When the test passed and the card is still blocked, the account team is the next contact.